**Test setup passed on our hand-built Enterprise Frontier Safeguards S3 bucket. That means everything matches Anthropic's template, correct?**

Not entirely. **Test setup**, the check in the Claude Console's **Connect storage** dialog for customer-owned storage in Enterprise Frontier Safeguards (beta), covers only part of your configuration. Three areas go unverified:

* **Most of the bucket policy.** Only the two statements that refuse other setups' roles are examined.
* **S3 Inventory configurations.** The test skips them.
* **The KMS key's policy and settings,** rotation included. The test just confirms that Anthropic can use the key through Amazon S3.

Compare each of these by hand with the CloudFormation template that you downloaded from the **Create in AWS** step.